**Login expiry warning and ⏸ badge (Claude Code 2.1.203)**

The login expiry warning was added in Claude Code 2.1.203, released July 7, 2026. It appears when your login is about to expire, so you can re-authenticate before background sessions are interrupted. The grey ⏸ badge came in the same version: it sits in the footer when Claude Code is in manual permission mode, which made the active mode always visible.